`organization_id` on the Claude API's List Connector Request Requesters endpoint is restricted for most keys. Unless the key has `read:compliance_org_data` or `read:org_audit` and was created for all of a parent organization's linked organizations, it may pass only its own organization's ID, and naming another organization returns 404. A key that has no organization of its own must always include `organization_id`. The endpoint is part of the beta Connectors API, offered only to Claude Enterprise organizations that do not have HIPAA readiness enabled.